**Handover letter to the new owner of our automated code reviewer**

You are inheriting a review harness, meaning the prompt and pipeline around the model, that was tuned for an earlier model and now runs on Claude Opus 4.8. One chart may alarm you: recall, the share of known bugs that the reviewer reports, can dip after this kind of switch. Suspect the harness before the model. Claude Opus 4.8 is meaningfully better at finding bugs than its predecessors, and internal evals show it ahead on both recall and precision, so a capability regression is the unlikely explanation.

Search our prompt for phrases like "be conservative," "only report high-severity issues," and "don't nitpick." Claude Opus 4.8 might take such wording more faithfully than earlier models did. It can examine the code just as thoroughly, identify a bug, judge that the bug sits below the bar we set, and leave it out of the report.

You can recognize the pattern by its shape. The investigation goes as deep as before, yet fewer investigations end in a reported finding, and lower-severity bugs are affected most. Precision, the share of reports that are real bugs, typically climbs while measured recall can slide.

The recommended wording for Claude Opus 4.8 begins by switching that filtering off:

```text
Report every issue you find, including ones you are uncertain about or consider low-severity. Do not filter for importance or confidence at this stage - a separate verification step will do that.
```

We have no verification step yet, and that is fine. The prompt can be used without an actual second step behind it.